**Decision guide: moving files in and out of a self-hosted Claude Managed Agents session**

The first question is what runs your sandboxes, the environments in which the agent works and keeps its files. The answer decides the transfer method, because there is no API for reading or writing a sandbox's working directory.

**Does Kubernetes or Docker Compose run them?** The working directory is `/workspace`. Supply code and data by attaching Git repositories to the session. To get results back, tell the agent to upload them or to run `git push`. The Files API is a second option on these platforms: it attaches files to a session and lets you download the session's outputs.

**Is the sandbox a worker that you start?** Work with the directory directly. Place the input files in the working directory before you send the message, then read the results from the same directory afterward.

**Do you start one container for each session?** Stage that session's files in a directory, and mount the directory as the container's working directory. Once the container has exited, collect the files.

| What runs the sandbox | How input arrives | How output leaves |
| --- | --- | --- |
| Kubernetes, Docker Compose | Git repositories or Files API | Upload, `git push` or Files API |
| Your worker | Placed before the message | Read from the directory |
| Your per-session container | Staged and mounted | Collected after exit |